`gateway.config.routes` in the MCP tunnel Helm chart (Claude Platform, research preview) lists the upstream MCP servers that Claude can reach through the tunnel. Each entry maps a name to an address reachable from the Kubernetes cluster. With the values below, Claude reaches the servers at `docs.<your-tunnel-domain>` and `search.<your-tunnel-domain>`.

```yaml
gateway:
  config:
    routes:
      docs: http://docs-mcp.internal:8080
      search: http://search-mcp.internal:8080
```